**Q: I assumed the LaunchDarkly plugin for Claude would only suggest a metric for my experiment and I'd have to set it up and instrument it by hand. Is that so?**

No, it goes further than a suggestion. The metrics skills in the LaunchDarkly plugin cover three steps. First, they help you choose the right metric for an experiment or a rollout. Second, they help you create that metric. Third, they help you add the `track()` call to your code. So the selection, the creation, and the code change are all part of what these skills assist with, for rollouts as well as experiments.